**Feedback loop: a definition for Skill authors**

"Feedback loop" names a way of writing an Agent Skill, the set of instructions in `SKILL.md` and related files that Claude loads on Claude Platform when a task calls for it. The Skill tells Claude to run a validator on its own work, repair whatever the validator flags, and run the check again, cycling until no problems remain. In shorthand, the pattern is "Run validator → fix errors → repeat." Building this cycle into the instructions greatly improves the quality of what the Skill produces.